**`bg-title-bar`: tint for a session window**

`bg-title-bar` is a color name that a Claude Code mod uses to tint the title bar of a Code tab session opened in its own window in Claude Desktop. Add it as a six-digit hex color to the light and dark colors that `makeColors`, the function that builds a theme from a few hex colors, returns. It requires Claude Desktop v19.28495.1 or later. With a third-party provider, the minimum is v19.56994.1.

```javascript
Object.assign(theme.inputs.light, { 'bg-title-bar': '#1d5fd1' })
Object.assign(theme.inputs.dark, { 'bg-title-bar': '#7fb0ff' })
```